**Claude Fable 5 as orchestrator in Block's migrations**

Claude Fable 5 served as the orchestrator in Block's code migration setup, as Bradley Axen, Head of AI Capabilities, described it in October 2026. A human engineer steered, and Fable coordinated the work across many sessions while concentrating on higher-level design: data models, API specs and algorithms. It directed up to dozens of smaller, more cost-effective models like Opus or Sonnet, which did individual tasks such as making the file edits and running tests. Earlier, humans had to coordinate that work, and models could take on one or a few pull requests (PRs) at a time.